**Q: Our client gets an HTTP 400 when listing files on the Claude API. Before I blame my query string, are there specific error codes I should be looking for?**

There are four. List Files (`GET /v1/files`) in the Claude API's beta Files API can return these codes, each with HTTP status 400: `claude_code_key_creator_not_member`, `cmek_key_disabled`, `cmek_key_network_blocked` and `organization_on_hold`. The code appears in the response body at `error.details.error_code`. Since all four share the same status, the status alone won't tell them apart, so have your client read and log that field. These codes come in addition to the general HTTP errors, which any Claude API method can return, so a failed listing won't necessarily carry one of the four.